The Legacy Reports group for Zoom Contact Center, in the Zoom plugin's granular OAuth scopes reference, has three endpoints that do not use the shared `contact_center:read:agent_report:admin` scope. List historical detail reports takes `contact_center:read:engagement_report:admin`, List agent's status history reports takes `contact_center:read:agent_status_report:admin`, and List historical queue reports takes `contact_center:read:queue_report:admin`. The Zoom plugin is a partner-built Claude plugin kept in Anthropic's knowledge-work-plugins GitHub repository.